**Migration log: a recipe parser moves from Claude Haiku 3.5 to Claude Haiku 4.5**

This illustrative log follows a small service that turns recipe text into JSON through the Claude API.

**December 19, 2025.** Anthropic announced the deprecation of Claude Haiku 3.5, the model behind the parser. The team opened a ticket to replace it. Claude Haiku 4.5 was the candidate, partly because structured outputs, the feature that guarantees a response conforms to a schema, had gained support for Claude Haiku 4.5 on December 4, 2025. The feature was still in beta, so the prototype sent a beta header along with the `output_format` parameter.

**January 12, 2026.** A developer's bookmark for `console.anthropic.com` opened `platform.claude.com`. The Claude Console had moved there as part of the Claude brand consolidation, and an automatic redirect kept existing bookmarks and links working. Nothing had to be fixed.

**January 29, 2026.** Structured outputs left beta on the Claude API for Claude Haiku 4.5, Claude Sonnet 4.5 and Claude Opus 4.5. The release widened schema support, improved grammar compilation latency and removed the need for a beta header. It also moved the parameter from `output_format` to `output_config.format`. Existing beta users could keep using the beta header during the transition period, so the team scheduled the edit for its next release. A proposal to run the parser on Amazon Bedrock got a note attached: structured outputs remained in beta there and on Microsoft Foundry.

**February 19, 2026.** Claude Haiku 3.5 was retired on the Claude API, where requests to it began returning an error. The parser was already running on Claude Haiku 4.5.